Rosalind runs a small protein chemistry group and has picked up AI habits in scraps: a tip from a postdoc, a trick from a conference hallway. She wants something orderly instead, and she needs to know how much of her week it will eat. Claude Academy offers AI Fluency for Scientists, a course currently in beta, built as a structured program that teaches an AI-fluent way of approaching scientific work. It contains 40 lessons and takes about 3 hours in total, so Rosalind can fit it into an afternoon or spread it over several days. One detail matters if she hopes to list it on her annual review: the course awards no completion badge.